**Is Claude batch processing limited to the direct Claude API?**

*My understanding was that you only get batches if you call Anthropic directly. Our team is set up on Google Cloud, and another group here uses AWS. Are we out of luck?*

No, batching isn't exclusive to the direct API. The Message Batches API, which processes large sets of Messages API requests asynchronously, is offered on three platforms:

* Claude API
* Claude Platform on AWS
* Claude Models on Google Cloud (Anthropic managed)

The feature has stable status on each of them and covers all models. Check the exact name of the offering each team uses. If yours is Claude Models on Google Cloud (Anthropic managed) and your colleagues use Claude Platform on AWS, both groups can submit Messages requests as batches.